Anthropic's OCSF mapping for the Compliance API assigns Security posture activities to classes and attributes of the Open Cybersecurity Schema Framework (OCSF), an open schema for security events. Your own pipeline applies it at a fixed point in the flow: first read the activities, then map them, then store them. As one example, an `org_security_control_attestation_updated` activity becomes an event of the OCSF Entity Management class (3004). The mapping is written for OCSF 1.6.0.